An animal shelter's adoption-matching chatbot uses `claude-sonnet-5-5`. The volunteer who maintains it wants a second model to guide tricky matches, and hopes to read that guidance in the logs.

The Claude API advisor tool (beta, header `anthropic-beta: advisor-tool-2026-03-01`) supplies the guidance, but not in readable form here. With `claude-sonnet-5-5` as executor (the request's `model`), the accepted advisors are `claude-mythos-5-2`, `claude-fable-5-2`, `claude-mythos-5-1`, `claude-fable-5-1`, `claude-mythos-5`, `claude-fable-5`, `claude-opus-5-6`, `claude-sonnet-5-6`, `claude-opus-5-5`, `claude-opus-5` and `claude-sonnet-5-5`. Each of them returns `advisor_redacted_result`, an encrypted payload that can be replayed but not read. Claude Opus 4.8, Opus 4.7, Opus 4.6, Sonnet 5 and Sonnet 4.6 advisors return a 400.

```json
{"type": "advisor_20260301", "name": "advisor", "model": "claude-opus-5"}
```

Because `claude-sonnet-5-5` rejects forced `tool_choice`, the volunteer should request the consultation in the prompt. Claude Opus 5.6 additionally needs the organization to meet its data retention requirement.